A manufacturer's IT group wants Claude to pull shift reports out of a desktop inventory program overnight. Its models come from Microsoft Foundry hosted on Azure, and a developer copied a model list from a colleague who uses Microsoft Foundry hosted on Anthropic.

The two hosting options have different lists for the computer use tool, the Messages API feature that lets Claude take screenshots and work the mouse and keyboard. Hosted on Azure, the tool is available for seven models: Claude Opus 5.5, Claude Opus 5, Claude Opus 4.8, Claude Sonnet 5.6, Claude Sonnet 5.5, Claude Sonnet 5 and Claude Haiku 5.5.

Only one model is in beta there, Claude Haiku 4.5, which needs the beta header `computer-use-2025-01-24`. Claude Opus 5.6 and the Fable and Mythos models on the colleague's list are absent from the Azure-hosted one.